Running the command below adds Claude API support to a Rust project by pulling a crate from crates.io.

```bash
cargo add anthropic
```

Treat minor version upgrades of this crate with care, because they can contain breaking changes at any point before version 1.0. The crate, named `anthropic`, is the Rust SDK for the Claude API, which was launched as a public beta on December 16, 2026.